**Reference: `user.message` and `user.interrupt` in each Managed Agents session state**

The two events a person most often triggers in a Claude Managed Agents session (beta API) behave differently depending on what the session is doing. Both are sent with `POST /v1/sessions/{id}/events`.

**The agent is running.** A `user.message` joins the server-side queue. A `user.interrupt` is handled before any pending user messages and puts the session into `idle`. When an outcome (a rubric-graded iterate loop) is in progress, the interrupt also sets `span.outcome_evaluation_end.result: "interrupted"`.

**The session is idle after a turn.** A `user.message` is accepted. An interrupt has nothing to stop and is normally a no-op.

**A call is waiting on the client (`stop_reason: requires_action`).** Only settle events, such as `user.custom_tool_result` and `user.tool_confirmation`, are accepted, and a `user.message` gets a 400. Async tools are the exception, since a session using them usually accepts a `user.message` while it waits.

**A self-hosted worker failed its claimed work item.** A memory-store mount error is one cause. The session shows `idle` with `stop_reason: requires_action`, and no error event explains it. This is the idle state in which `user.interrupt` does something: it puts the work back in the queue so the next worker claim picks it up.

**The session is paused at its budget (`budget_reached`).** A `user.message` returns a 400, because the session takes settle events only. A `user.interrupt` is accepted without error but ignored. It is not persisted, it changes nothing, and an active outcome does not receive the `"interrupted"` result.